**Device authorization flow in Zoom**

The device authorization flow, known in the industry as the Device Authorization Grant (RFC 8628), uses the grant type `urn:ietf:params:oauth:grant-type:device_code`. According to the `zoom-oauth` skill of the partner-built Zoom plugin in Anthropic's knowledge-work-plugins repository, it is the flow for Zoom apps on devices without browsers, such as TVs and kiosks. It is implemented with polling, and the skill's `examples/device-flow.md` contains a complete polling implementation.